When a conversation's title no longer fits, a user on a Claude consumer plan such as Free, Pro or Max can change it. After opening the conversation, the user clicks the title displayed at the top of the screen, which reveals the available options. "Delete" is one of them, and the option for giving the conversation a different name is "Rename".